`ZoomVideoSDKLiveTranscriptionStatus` is the enum for live transcription status in the Zoom Video SDK for Windows. It has two values, stop and start, declared in that order in the API reference of the partner-built Zoom plugin (anthropics/knowledge-work-plugins). The value names are spelled differently from the enum name, since they place an underscore between `LiveTranscription` and `Status`.

```cpp
enum ZoomVideoSDKLiveTranscriptionStatus {
    ZoomVideoSDKLiveTranscription_Status_Stop,
    ZoomVideoSDKLiveTranscription_Status_Start
};
```